The moderators of a fan-fiction community already triage reports all day, and they have agreed to take flagged activity from the site's Claude-powered writing helper too. The developer needs to hand that job over at the start of a 9 a.m. shift.

The control is Anthropic Human Review, also called Human Review, under which a small, specialized team at Anthropic can review what automated safety monitoring finds. On Claude Platform with Anthropic-managed storage (storage that Anthropic runs), the Claude Console may show **Who reviews flagged cases?**. If it does, **My organization** turns Anthropic Human Review off and **Anthropic** turns it on.

A change takes up to 2 hours to apply, so selecting **My organization** by 7 a.m. meets the deadline. A workspace on Enterprise Frontier Safeguards (EFS, in beta) needs no such step, since Anthropic Human Review is always off there.